Helen leads strategy at a logistics firm where AI has so far meant a few features added to customer products. She wonders what a broader commitment would include and looks for a company that has defined one.

Quantium, the data analytics and AI consulting company profiled in Anthropic's Claude case study, launched a strategy called "ALL IN on AI." It is a company-wide commitment to put AI at the center of everything Quantium does, and it deliberately goes past building AI into products and solutions. The strategy asks every team member to use AI daily, trains staff to get the most out of AI, and sets clear goals for AI adoption. The case study names as its most important aim an environment where Quantium's data and AI specialists can innovate with these tools and free up time for more strategic work.